At a budget meeting, a chief technology officer hears a colleague insist that a cheaper model can at best match the current one. She wants a real customer's report that bears on the claim.

Gamma, an AI-powered presentation platform, offers one in Anthropic's customer story. Co-founder Jon Noronha began with the same assumption when Gamma tested Claude 3 Haiku against the large language model (LLM) that it had been using, and the results surprised the team. "In our evaluations, Claude 3 Haiku exceeded our previous LLM on output quality, in spite of being significantly more cost-effective for our business," he said. He added, "I had expected similar quality for lower cost, but Claude 3 Haiku exceeded our expectations." The finding is Noronha's account of Gamma's own evaluations, so she should present it to her colleague as one company's result.